**A few of our matters wrap up this term. Can I just run `/semester-handoff` and let it close them out?**

No, closing cases is outside what it does. The `/semester-handoff` skill in the legal-clinic plugin of Anthropic's claude-for-legal repository is meant for cases that move on to the next cohort. A case that closes at semester end should get a final internal status memo for the file and be marked closed in the handoff document. The command for that memo is:

```
/legal-clinic:status internal
```

The status skill supports three audiences, `client | internal | court`, and `internal` is the one for this memo. The professor must sign off on a case-closing memo before the case is marked closed.